**Q: We deploy several times a day, and each restart kills the PHP process that watches a running Claude Managed Agents session. In what order should the new process pick things up again?**

Open the stream, read the history, then tail. Start with `streamStream()` from the PHP SDK's beta namespace. The stream buffers incoming events while it is open, so whatever the agent does during your history read waits for you. Next, list past events to build a set of seen IDs. Only then iterate the live stream, skipping IDs in that set.

```php
$streamingClient = new GuzzleHttp\Client(['stream' => true]);

$stream = $client->beta->sessions->events->streamStream(
    $session->id,
    requestOptions: ['transporter' => $streamingClient],
);
// then: list history, then: foreach ($stream as $event)
```

Pass the streaming Guzzle client as the transporter, because PHP's default buffered PSR-18 client never returns for this open-ended stream.